Suppose a developer notices a mistake in a prompt after sending a batch of requests to Claude. Editing the batch in place is not possible. The fix has two steps: cancel the batch, keeping in mind that the cancellation may not be immediate, and submit a replacement. This cancel-and-resubmit approach is how changes are made in the Message Batches API.